**Zoom Contact Center video client events**

The Zoom Contact Center video client has six events, according to the Contact Center Web Reference Map in the Zoom plugin for Claude (part of Anthropic's knowledge-work-plugins repository). Four begin with `video-`: `video-start`, `video-end`, `video-click-end` and `video-force-end`. The two that do not are `notification-join-call` and `task-created`. Every name is lowercase and hyphenated. In the map's order they are:

```
video-start
video-end
notification-join-call
video-click-end
video-force-end
task-created
```